**Q: While reviewing a draft paper with the PDF Viewer plugin, I'd like to leave remarks and maybe draw a box around a figure. What does the annotate command give me for that?**

For remarks, `/pdf-viewer:annotate` offers two comment annotation types. A note is a sticky note, and freetext is text that is visible on the page. For drawing, it offers three shape types: rectangle, circle and line. A rectangle would serve for the box around your figure, and either comment type can hold your remarks, with freetext the one described as visible on the page. The command is part of the PDF Viewer plugin in Anthropic's GitHub repository anthropics/knowledge-work-plugins, and it also lists text markup, stamps and images.